`quantities` is a required line-item field on the intake form contract in the claude-for-manufacturing plugin, and it is a list of objects, not a scalar. Each object has a `qty` and a `uom` (unit of measure):

```yaml
quantities:
  - qty: 100
    uom: each
  - qty: 500
    uom: each
  - qty: 1000
    uom: each
```

A quantity given as a range or with price breaks has its structure captured and is never averaged. The contract's reason is that setup cost amortizes across quantity, so the breaks are the whole reason unit price drops with volume, and averaging would destroy what the `quote-build` skill exists to compute.